The Claude Code team at Anthropic set a target for most pull requests (PRs) to merge with at most one person involved, counting the author, without an increase in reverts or incidents. "The path to an AI-native SDLC" (December 17, 2026) gives this as an example of a measurable goal. The article reports that from June to September, merged PRs to the Claude Code codebase more than doubled while the share that had to be reverted fell by more than 40%.